Per-class eval coverage is a rule in Claude API cost optimization: an eval vouches only for the traffic class, or distinct workload, that it covers. On a path outside that coverage, a tradeoff lever (budgets, effort, model choice or a multi-model architecture) is marked "needs an eval before applying". That is the same marking a project receives when it has no eval at all.